Thinking support, the computer use beta, and the option to turn off tool calls reached Ruby users of Anthropic's SDK in the same alpha release. Thinking arrived alongside the claude-3.7 model, the beta carried the identifier `computer-use-2024-10-22`, and a new Haiku model was added as well. These API features were listed for the Anthropic Ruby SDK's 0.1.0-alpha.1 release of 2025-04-08.